A knowledge manager at a consulting firm heard that Claude could connect to code repositories and asked whether that link was a one-off or the start of connections to other places where her company keeps information.

Anthropic answered this in its September 10, 2024 announcement of the Claude Enterprise plan. It described the plan's GitHub integration, which syncs GitHub repositories with Claude, as the first of the native integrations it was building to connect Claude to customers' most important data sources. The stated purpose was to enable Claude to provide more relevant and insightful assistance. At that date the GitHub integration itself was in beta for early Enterprise plan users, with broader availability planned for later that year.